Polling is unnecessary for an application that needs to know about lifecycle changes to Claude Managed Agents environments or memory stores. Webhooks deliver those changes. Environments are covered by four event types whose names begin with `environment.`, and memory stores are covered by three event types whose names begin with `memory_store.`. Webhook coverage of both resources dates from July 22, 2026.